Claude Enterprise's cost controls have an order that Anthropic generally suggests following. Access gating, which decides who can use which products, comes first. Model controls, which govern the models a team can access and the model a new conversation starts on, come second. Hard spend caps, which put ceilings on usage, come last. Anthropic's reason, given in its August 2026 cost guide, is that it is hard to set a sensible limit before seeing a month of real usage.